**Do I have to list every subdomain separately in a Managed Agents domain list? Does capitalization matter?**

No to both. In Claude Managed Agents (beta header `managed-agents-2026-04-01`), a domain in the `allowed_domains` or `blocked_domains` list of `web_search` or `web_fetch` matches that host and all of its subdomains. Hostnames are compared without regard to case.

Coverage runs downward only. `example.com` covers `docs.example.com`, but `docs.example.com` covers neither its parent `example.com` nor a sibling such as `api.example.com`. This Python entry lets `web_fetch` reach `example.com` and every subdomain beneath it:

```python
{"name": "web_fetch", "allowed_domains": ["example.com"]}
```

An environment's `allowed_hosts` list, used with `limited` cloud networking, works differently: its entries match one exact host unless they start with `*.`.